**Scopes for listing, reading, adding, updating and deleting Zoom Rooms**

To add a Zoom Room through the API, the matching granular OAuth scope is `zoom_rooms:write:room`; reading a room's profile maps to `zoom_rooms:read:room`, changing that profile to `zoom_rooms:update:room`, and removing the room to `zoom_rooms:delete:room`. Listing rooms uses a different resource name, `zoom_rooms:read:list_rooms`. All five end in either `:admin` or `:master`, as in this pair:

```text
zoom_rooms:write:room:admin
zoom_rooms:write:room:master
```

These mappings appear in `granular-scopes.md`, the Zoom plugin's OAuth reference in Anthropic's knowledge-work-plugins repository, under the endpoints Add a Zoom Room, Get Zoom Room profile, Update a Zoom Room profile, Delete a Zoom Room and List Zoom Rooms.